Nadia's photo contact sheet tries to enlarge itself as soon as it loads in Claude, and nothing happens. She wants photographers to be able to move it out of the chat when they choose.

An MCP App view, one rendered instance of the app's UI, asks for this with `requestDisplayMode`, called directly inside a click or key handler. In TypeScript with the MCP Apps SDK, where `app` is her `App` instance and `expandButton` is a button in the view:

```ts
expandButton.addEventListener("click", async () => {
  const { mode } = await app.requestDisplayMode({ mode: "fullscreen" });
  console.log(`Claude set the display mode to ${mode}`);
});
```

With a recent click or key press in the view, Claude opens it in the side panel, where the mode is also `fullscreen`. Without one, Claude refuses the request, which explains her on-load failure. Where the panel can't open, the view opens full screen if Claude offers that mode.